Repeated prompts about files from outside a task's outputs folder are expected on older releases of Claude Desktop on third-party (3P). Any design or deck change that draws on such a file triggers a question in versions earlier than 20.10192.0. Uploads of such files keep prompting, one upload at a time, in versions earlier than 20.12914.0. These prompts appear even when the user has already selected **Allow for this task**, the approval option that otherwise stops Claude from asking again in that task for the same kind of change.